The Object (principal) ID of a user-assigned managed identity is the value that identifies an Azure Kubernetes Service (AKS) workload to Anthropic under Entra Workload Identity. Microsoft Entra writes it into both the `sub` and `oid` claims of the token, and the Anthropic federation rule for Claude API access matches on `oid`. The Azure CLI exposes it as `principalId`:

```bash
IDENTITY_OBJECT_ID=$(az identity show \
  --resource-group <RESOURCE_GROUP> \
  --name claude-inference-identity \
  --query principalId -o tsv)
```